Clean up, the step that follows verification in the Docker Compose setup of a Claude Enterprise MCP tunnel, has one action: remove the tunnel. It is conditional and isn't part of finishing a deployment. Carry it out only when you don't need the tunnel anymore, and leave the tunnel in place while your organization still relies on it.